Curious how his Maven build reached an allowed repository from inside a sandbox on his Mac without any proxy settings of his own, a backend developer looks at what was passed to Java.

Anthropic Sandbox Runtime (srt) does the setup for him. On macOS and Linux it injects a small `-javaagent` through the `JAVA_TOOL_OPTIONS` environment variable. That variable carries only the path of the agent's jar; the proxy credential stays in `HTTPS_PROXY`. When the JVM starts, the agent does three things. It sets `http[s].proxyHost`/`Port` and `http.nonProxyHosts` from the proxy environment variables, it re-enables Basic auth for CONNECT tunnels, and it installs an Authenticator for the proxy endpoint. The agent exists because the JVM ignores `HTTPS_PROXY` and accepts proxy credentials only through `java.net.Authenticator`.